**Code review: an agent loop that runs tools from refused responses**

The following Python function handles a Claude Messages API response that has been decoded from JSON into a dict. `run_tool` and `handle_refusal` are the application's own helpers.

```python
def handle(message):
    if not message["content"]:
        return handle_refusal(message)
    for block in message["content"]:
        if block["type"] == "tool_use":
            run_tool(block)
```

**Problem 1: empty content is used as the refusal test.** A refusal has empty `content` only when it arrives before any output. It can also arrive partway through, and `content` then holds whatever blocks were produced up to that point. The reliable test is `stop_reason == "refusal"` on the 200 response.

**Problem 2: a refused tool call can execute.** A refusal may follow a fully formed `tool_use` block. In that case `stop_reason` reads `refusal` where it would otherwise have read `tool_use`. The block looks valid, but a tool call from a refused response must not be run.

**Problem 3: partial output is treated as usable.** Blocks that precede a refusal are incomplete and should be thrown away.

The revised version checks the stop reason first and passes along only the details:

```python
def handle(message):
    if message["stop_reason"] == "refusal":
        return handle_refusal(message["stop_details"])
    for block in message["content"]:
        if block["type"] == "tool_use":
            run_tool(block)
```

One further note concerns retries. A refused request counts against rate limits whether it was declined early or late. A single user turn can also generate several refusals, for example from an agent and its subagents, so the retry budget should be set for each request.